# Review comments on a plugin test plan

The plan under review covers a Claude plugin (a folder of skills and an MCP connector) that five colleagues will try before release.

> **Plan, step 1:** Send the zip around. Each tester uploads it in claude.ai.

Uploading suits the author working alone. You zip the plugin folder, open https://claude.ai/customize/plugins/yours, select **Add > Upload plugin**, and pick the zip, after which the plugin appears on your own account and can be checked on claude.ai and in Cowork. For a group, please use a marketplace instead. Push the folder to a Git repository that is set up as a marketplace, and have every tester select **Add > Add marketplace** on their plugins page and enter the repository URL. All five then install the same copy.

> **Plan, step 2:** Work out distribution separately after testing.

The marketplace from step 1 already covers one release route. A marketplace is a Git repository with a `marketplace.json` that lists the plugin, and anyone who receives the URL can add it. They can do that through **Add > Add marketplace** in claude.ai or from the Claude Code command line, so terminal users are served too.

> **Plan, step 3:** The plugin passes if the skills show up.

Seeing the skills confirms that the parts load, and nothing more. To learn whether they improve Claude's output, write eval cases and run `claude plugin eval` in Claude Code. The command grades the results and compares them with a run that lacks the plugin. Please add that comparison to the pass criteria.